Connected accounts, two kinds of transactions and a prepaid balance are the Open Finance subjects named by four tools on a Claude marketplace listing. The accounts tool is `open_finance_connected_accounts_list`. The transaction tools are `open_finance_prepaid_transactions_list` and `open_finance_credit_card_transactions_list`. The balance tool, the only one of the four ending in `_get`, is `open_finance_prepaid_balance_get`. All four are listed by the PicPay plugin.